# Runbook: using the Cyber Verification Program when your workspace is on Legacy ZDR

This runbook is for a team whose workspace is on Legacy ZDR (ZDR stands for Zero Data Retention) and that wants to use the Cyber Verification Program. The other arrangement mentioned here is Enterprise Frontier Safeguards (EFS), a beta that provides ZDR through customer-owned storage.

**Step 1: Check the program's condition for each arrangement.**
- Under Legacy ZDR, the organization needs a data retention exemption that covers the program.
- Under EFS, the program is usable, but on some platforms only. Confirm your platform before planning around it.

**Step 2: Check the model separately.** If the model you plan to call requires data retention, a Legacy ZDR workspace can use it only when Anthropic has authorized your organization to use that model under Legacy ZDR. Unauthorized requests to the model fail.

**Step 3: If the model is not authorized, pick another workspace for those requests.**
- An EFS workspace can send them.
- A workspace on Anthropic-managed storage can send them too. The trade-off is that Anthropic stores encrypted copies of your prompts and responses.

**Step 4: If you choose EFS, follow your platform's path.** With Legacy ZDR on Claude Models on Google Cloud (Anthropic managed) or on Claude Platform on AWS, create a new workspace. Select **Enterprise Frontier Safeguards** during its creation.

**Step 5: Record both results.** Write down whether the program is allowed in the chosen workspace and whether the model is. One depends on the exemption or the platform, and the other depends on the authorization or the workspace type.